**One brief, four authors, no more attachments**

An events team at a university keeps emailing versions of a conference brief back and forth, and nobody knows which attachment is current.

Claude Docs suits them. On paid Claude plans (with the admin having turned it on for Team and Enterprise), it creates living documents: rich-text pages that a person and Claude write together. The team lead might ask, "Draft a one-page brief for the spring conference as a doc I can share with the team."

Claude drafts in front of her, asks clarifying questions and explains its choices in comments. Once she shares the doc, she and her colleagues can edit it at the same time, and changes save as they go. Direct editing happens on desktop or web, and each colleague needs a Claude account to open the doc.